Priya, a platform engineer, runs a telemetry collector for her company and wants the Claude Desktop fleet's connection to it authenticated through centrally managed settings. Claude Desktop v1.30096.1 (2026-08-13) added two OpenTelemetry managed configuration keys for this job. `otlpAuthMode` is an enum for collector authentication, with the values `none` and `inference-credential`. `otlpHeadersHelper` is a string that names an OpenTelemetry headers helper script.

Those names are the MDM keys, which are deployed through a plist or the registry. In a local configuration file or in bootstrap remote configuration, the same settings sit under `otlp` as `authMode` and `headersHelper`:

```json
{
  "otlp": {
    "authMode": "inference-credential",
    "headersHelper": "<string>"
  }
}
```

Priya picks one of the two `authMode` values and replaces `<string>` with her helper script. Both keys first shipped in v1.30096.1, so she checks that her machines run that release or a later one.